Suppose a PHP function receives a role as a string and has to produce a Claude API message object for it. Under API version `2026-10-21`, each role has a class of its own, but the function does not have to pick one by hand. `MessageParam::with()` selects the class that matches `role`, and `BetaMessageParam::with()` does the same for beta messages. A call written with named arguments can stay exactly as it was before the upgrade, while a positional call must put `role` first.

```php
$message = MessageParam::with(role: $role, content: $text);
```